**Which API carries non-English work on each platform**

Running Managed Agents in languages other than English is listed for the Claude API, Claude Platform on AWS and Claude Models on Google Cloud (Anthropic managed), and those three also cover the Messages API. On Microsoft Foundry, Amazon Bedrock, Amazon Bedrock (bedrock-runtime) and Claude Models on Google Cloud (Google managed), the listing is for the Messages API. The feature in question is Claude's multilingual support, which is stable on each of these platforms.